An effort cut that shaves a little off a Claude-powered app's cost per run can still be turned down. In an eval-driven cost-reduction search, the saving must exceed an amount that the developer registered before round 1, and it must be computed at the pricing basis stated for the search rather than on some other accounting. The rule that demands this strictly-cheaper result is the cost-margin gate, the second of the three adoption gates.